**Q: I assumed that revoking the tunnel's setup and connect tokens covered all the credential rotation after an MCP tunnel compromise in Claude Enterprise. Is there more?**

There is. Revoking entries under **Setup tokens** and **Connect tokens** deals with the tunnel's own tokens. OAuth credentials get their own step in the response: for each server that the tunnel routes to, rotate the OAuth tokens and secrets that the server issued. An authorization server counts if the tunnel routes to it.

Keep in mind what the compromise can expose. An intruder who holds the connect token and a certificate's private key from your tunnel stack can run a proxy that Anthropic trusts and read your requests. Go through every server behind the tunnel, one by one.